Tomasz holds the `developer` role in his scooter-repair chain's Claude Console organization and manages API keys there every week. Now he wants a script that lists who belongs to the organization, but he can't get the admin credential for it.

Member management from code goes through the Admin API. In a Claude Console organization, two routes to it require the admin organization role: creating a Console Admin API key (it starts with `sk-ant-admin...`), and signing in with the `org:admin` scope to obtain an access token. The `developer` role covers playground and managing API keys, which doesn't unlock either route.

Someone with the `admin` role has to provision the key or obtain the token, or Tomasz needs that role himself. The API also accepts an organization-scoped personal or service account key, but such a key carries only its linked account's permissions.